The data layer of the Model Context Protocol (MCP) implements an exchange protocol based on JSON-RPC 2.0. It defines the structure and semantics of the messages used in client-server communication. Its scope includes capability and version discovery, along with the core primitives, such as tools, resources, prompts and notifications. Conceptually it is the inner of the two MCP layers.